Writing an internal runbook for a math homework helper, a developer types: "Anthropic's encrypted files are kept for exactly 28 days, starting when the student closes the session." A reviewer flags the line as wrong in two places.

The files are Sealed Safety Data, the encrypted prompts, responses, and model reasoning that Enterprise Frontier Safeguards (EFS, a beta feature for Claude) places in a bucket the customer owns. First, the retention period is "up to 28 days". The number is a ceiling, so the runbook shouldn't promise that every item lasts the full 28 days. Second, the count begins when the app sends the request to Claude, which is unrelated to when a tutoring session ends. A corrected line reads: "Sealed Safety Data has a retention period of up to 28 days, counted from the moment we send the request."